**In a raw HTTPS call to `bedrock-runtime`, what do I put in the `/model/.../invoke` part of the URL for Claude Opus 5.6?**

Use the model's inference profile ID. On Amazon Bedrock's `bedrock-runtime` endpoint, that ID joins three things: a routing prefix, a period, and the base model ID. Claude Opus 5.6 has the base ID `anthropic.claude-opus-5-6`, so with the `global` prefix the URL looks like this:

```text
https://bedrock-runtime.us-west-2.amazonaws.com/model/global.anthropic.claude-opus-5-6/invoke
```

The general shape is `{prefix}.{base model ID}`. Bedrock also accepts the profile's full ARN in place of the short ID, in the form `arn:aws:bedrock:{region}:{account-id}:inference-profile/{inference-profile-id}`. Claude Opus 5.6 is a Covered Model, so check that your account meets its data retention requirement before sending the request.